A translational scientist hopes a multi-dose trial will hint at whether a blood marker tracks with response, although the study wasn't sized for that question. Anthropic's clinical-trial-protocol skill places such work in exploratory analyses, protocol Section 9.4.9.

Her question fits the correlation analyses between biomarkers and efficacy endpoints, which use Pearson or Spearman correlation and scatter plots. The list also includes exploratory endpoints; post-hoc subgroup analyses, which were not pre-specified and are clearly labeled as post-hoc; responder analyses; dose-response analyses for efficacy and safety when there are multiple dose levels; and longitudinal analyses using mixed models for repeated measures or growth curves. All of these generate hypotheses for future studies. They are neither powered nor adjusted for multiplicity (the testing of many questions at once), so results are interpreted with caution because of the risk of false positives.